Property listings at a real-estate portal are drafted by a Python service with one model name hard-coded. The company is shifting that service from the Claude API to Amazon Bedrock, and the developer plans to reuse the same string.

That string has to change, because Claude Fable 5.1 carries a prefix on Bedrock. A lookup table keeps the names straight:

```python
FABLE_5_1_IDS = {
    "Claude API": "claude-fable-5-1",
    "Microsoft Foundry": "claude-fable-5-1",
    "Claude Platform on AWS": "claude-fable-5-1",
    "Google Cloud (Google managed)": "claude-fable-5-1",
    "Google Cloud (Anthropic managed)": "claude-fable-5-1",
    "Amazon Bedrock": "anthropic.claude-fable-5-1",
    "Amazon Bedrock (bedrock-runtime)": "global.anthropic.claude-fable-5-1",
}
```

The AWS entries are easy to confuse. Claude Platform on AWS uses the plain `claude-fable-5-1`, Amazon Bedrock adds `anthropic.`, and bedrock-runtime adds `global.anthropic.`. Both variants of Claude Models on Google Cloud keep the unprefixed ID.